Watching a chart of token usage for his overnight support bot, Chidi sees a steady upward slope: each ticket handled makes the conversation a bit larger than before, even though the tickets are unrelated.

The Claude Cookbook's compaction recipe, published November 24, 2025, describes the same pattern in its customer service example. When an agent processes 20-30 tickets in sequence, the conversation history fills with tool results from every classification, every knowledge base search and every drafted response, and tokens grow linearly.

Chidi's fix in the Anthropic Python SDK (0.74.1 or later) is automatic context compaction through the `compaction_control` parameter. It monitors token usage per turn and, once the configured threshold is exceeded, has the model write a summary, clears the history and resumes from that summary. If the bot runs on Opus 4.6, server-side compaction is recommended instead.